**Where a STDIO MCP server in TypeScript can send its logs**

Logs from a TypeScript Model Context Protocol (MCP) server on the STDIO transport need a destination other than stdout, since writing to stdout would break the server's JSON-RPC messages. Two destinations are suitable: stderr and files. A logging library configured for either one does the job. Without a library, the call that reaches stderr is `console.error()`, so a startup notice is written like this:

```javascript
console.error("Server started");
```

That call takes the place of `console.log()`, which defaults to stdout.